An administrator at a game studio provisions his team's Anthropic Workspaces from a Go program. He has been asked to set one Workspace up for zero data retention, and the SDK version pinned in his project shows no matching value for the setting he expects to use.

The setting is `safeguards_storage` on the Workspace, and the value is `none`. The Anthropic Go SDK added `none` to Workspace `safeguards_storage` for zero data retention in version 2.25.0, released on 2026-12-18. His program should move to 2.25.0 or a later version and set `safeguards_storage` to `none` on that Workspace. Any of his code that reads the setting and switches on its value should get a case for `none` as well.